**Android WebView troubleshooting in the Zoom plugin's virtual-agent skill**

The Zoom plugin, kept in the `partner-built` folder of Anthropic's knowledge-work-plugins repository on GitHub, is a Claude plugin for planning, building and debugging Zoom integrations. Its virtual-agent skill contains a page titled "Android Common Issues" that treats four problems: a bridge callback that never fires, a link that opens in the wrong context, the deprecated `openURL` path, and a campaign that works on web but not on mobile. The first three are covered here.

A silent callback has two checks, one about timing and one about naming. The JavaScript (JS) bridge has to be injected after the page has loaded and after the SDK is ready. The names used with `addJavascriptInterface` also have to match the names of the injected handlers.

For a link that opens in the wrong place, the skill asks for two pieces of implementation together rather than a choice between them: `shouldOverrideUrlLoading` and multi-window behavior. It adds that the `_self` path and the `_blank` path should be told apart explicitly.

The third problem also concerns links. The page marks the `openURL` path as deprecated and writes the command form in abbreviated notation:

```
{"cmd":"openURL"...}
```

Its advice is to avoid depending on that command as the primary flow. The preferred design opens links with an anchor or with `window.open` and pairs that with a native interception policy.